API key deletion closes out a customer's move from their own Claude API key to Linked billing, a feature of the Claude Platform OAuth beta. By that point you have linked the customer, stored their `connection_id`, and started billing their requests as your operator service account with `bill_to: "user_profile"` in `billing_policy`. The remaining step has two parts: delete the API key that you stored for them, and tell the customer that you did.